**`content_expires_at` on a flagged message**

`content_expires_at` is the expiry time returned when you read a flagged message through the Safety Cases API, a beta part of Anthropic's Compliance API. It falls at most 28 days after the message's own `created_at`. A Safety Case (a case Anthropic sends you to investigate) doesn't push that time back by staying open, and the message can become unreadable before the stated time. Read and save each message as soon as its case arrives.

```json
"created_at": "2026-11-23T17:58:12.482913Z",
"content_expires_at": "2026-12-21T17:58:12.482913Z"
```